A `retries_exhausted` idle event with open scripts means those scripts will not continue, when it follows a failed restart in a Claude Managed Agents session with async tools (beta). The failed restart is an `exhausted` error (a `session.error` event whose `retry_status` type is `exhausted`) from outside a model request, arriving as the server starts to run the thread again. When that thread next runs, the server ends all of its open scripts. Scripts that wait on you are ended along with the rest.